**I run my own MCP client in my app, and I'm about to write a pile of glue code that maps MCP objects onto Claude API request objects. Has Anthropic already built that?**

Yes. The Anthropic SDK offers client-side MCP helpers, which are functions that convert between Model Context Protocol (MCP) types and Claude API types. They are meant for developers who manage the MCP client connection themselves, for example with local stdio servers, MCP prompts, or MCP resources. You use an MCP SDK for your language, such as the TypeScript MCP SDK, alongside the Anthropic SDK, and the helpers remove the need for hand-written conversion code. Helpers exist for Python, TypeScript, C#, Go, Java, PHP and Ruby; the Rust SDK doesn't have them.